Claude Code is not limited to source repositories: it works in any directory. Started inside a notes vault, a documentation folder or some other collection of markdown files, it can search, edit and reorganize that content just as it would code. Each tool call reads files fresh, so a change saved from a different application becomes visible to Claude the next time it reads that file.